**Proxy setup on Node.js: is the newest undici fine?**

*I'm on Node 22 and need Claude API calls to go through a proxy. I installed undici 8 and its `ProxyAgent` isn't working.*

The version is the problem. On Node.js 22 and 24, `ProxyAgent` from `undici` 8 doesn't work with the built-in `fetch`, which is what the Anthropic TypeScript SDK (`@anthropic-ai/sdk`) uses. Install `undici` 7, which provides `ProxyAgent`:

```bash
npm install undici@7
```

Then create the agent with your proxy's URL and pass it as `dispatcher` inside `fetchOptions`, the client option for custom `fetch` settings:

```typescript
import Anthropic from "@anthropic-ai/sdk";
import * as undici from "undici";

const proxyAgent = new undici.ProxyAgent("http://localhost:8888");
const client = new Anthropic({
  fetchOptions: {
    dispatcher: proxyAgent
  }
});
```

Swap `http://localhost:8888` for the address of your own proxy.